**Q: Small team here, and we'd like Claude Code to stick to Sonnet and Haiku, even for folks who never touch the model picker and leave it on Default. Can someone paste a config?**

Use both of these keys:

```json
{
  "availableModels": ["sonnet", "haiku"],
  "enforceAvailableModels": true
}
```

The first restricts named selections to Sonnet and Haiku models. The second extends the list to the **Default** option in `/model`, which then resolves to the first of those models that is available. `enforceAvailableModels` requires Claude Code v2.1.175 or later. If your organization deploys any managed settings, put it there, because Claude Code then ignores that key in other settings files.